Which model runs, what system prompt it follows, and which tools, MCP servers and skills it can use all need a home in Claude Managed Agents. These settings together describe the capabilities and persona of an agent, and the platform keeps them in one persisted, versioned object. That object is called the Agent, and its endpoint is `/v1/agents`.